A few hundred dollars is a common spend-limit ceiling for a pilot month of Claude-assisted on-call, with the real figure left for the pilot to measure. That suggestion comes alongside a request for read-only connections, in which the pager tool may be used to read incidents but is given no paging permission yet. Both appear in the fill-in-the-blanks message that the On-Call Kit provides for asking a Claude organization Owner to provision Claude Tag, the @Claude that lives in Slack channels.